An MCP toolset can serve as the definition that a `tool_addition` block delivers in a system message partway through a Claude API conversation, under a beta that Anthropic announced on September 22, 2026. Two headers are needed together for this case. One is `inline-tools-2026-09-15`, which covers tool definitions in mid-conversation system messages, and the other is the MCP connector's header, `mcp-client-2026-09-15`.